People used to typing `/cost` or `/stats` in Claude Code could keep doing so after release 2.1.118, dated April 23, 2026, but each had become a shortcut to a tab in a combined view. The two formerly separate commands were merged into a single one with a tab for each, and the command they were folded into was `/usage`.